**`json.load(sys.stdin)` in a Python status line script for Claude Code**

`json.load(sys.stdin)` reads and parses, in one step, the session JSON that Claude Code sends to a Python status line script. From the resulting `data`, the script takes the model's display name and the context usage percentage, where `or 0` handles a null value. String multiplication then builds a 10-character bar.

```python
#!/usr/bin/env python3
import json, sys

data = json.load(sys.stdin)
model = data['model']['display_name']
pct = int(data.get('context_window', {}).get('used_percentage', 0) or 0)

filled = pct * 10 // 100
bar = '▓' * filled + '░' * (10 - filled)

print(f"[{model}] {bar} {pct}%")
```